**Q: I'm batching events for a Claude Managed Agents session and was going to put two system messages at the top of the array, before the user's message. Is that OK?**

That breaks the rules for the Claude API's beta Send Events endpoint, `POST /v1/sessions/{session_id}/events`. A system message event adds privileged context to the session as a `role: "system"` turn, and three placement rules apply:

- A request holds at most one.
- It must be the final event in the `events` array.
- It must immediately follow the `user.message`, `user.tool_result` or `user.custom_tool_result` that it accompanies.

Merge your two messages into one and place it last, right after the user message. System message events work only on models that accept mid-conversation system messages.